In-house counsel at a software group is reviewing an Anthropic agreement out of professional interest. Her group has a parent company and two sister subsidiaries, and she wants to know who would count as the signing party if one subsidiary submitted code.

The claude-code-playground Individual Contributor License Agreement (CLA) v2.2 settles this in its definitions. "You" (or "Your") means the copyright owner, or the legal entity authorized by the copyright owner, that is making the agreement with Anthropic, PBC. For legal entities, the one making a contribution is grouped with all other entities that control it, are controlled by it, or are under common control with it, and together they are considered a single Contributor. A parent that controls the subsidiary, and a sister company under common control with it, would be part of that one Contributor.